**Beyond opening up the input and output schema types, what else does an MCP SDK need to change for SEP-2106?**

Two more updates appear in the implementation guidance of SEP-2106, the Model Context Protocol (MCP) proposal created on 2026-01-06. SDKs need to update their types for `structuredContent`, a tool's structured result, to accept any valid JSON value. They also need to update their JSON Schema definitions to match the loosened `inputSchema`, `outputSchema` and `structuredContent` types.

In TypeScript, widening `structuredContent` from `{ [key: string]: unknown }` to `unknown` is source-breaking for typed consumers: `result.structuredContent?.temperature` no longer type-checks without a narrowing guard. SDK maintainers should document the migration in release notes and, where ergonomic, provide typed helpers. SEP-2106 is Final and historical; the current MCP specification is authoritative.